Halfway through a tricky database migration, Marco decides that he wants nobody else's commits on this one branch, including the automated fixes that have been arriving from Claude. He still likes the help on his other pull requests, so switching it off everywhere would be too much.

Those fixes come from PR Steward, the agent that works on the GitHub pull requests you open in repositories where it's on. It can be stopped on a single pull request in either of two ways. Marco can remove the `claude-pr-steward-watching` label, which PR Steward keeps on a pull request while it watches it, or he can post this comment:

```text
@claude stop
```

Both actions apply to that one pull request. Turning PR Steward off for all of his pull requests is a separate choice in his settings on claude.ai.